**We have a sharp junior analyst who has never written production code but is keen on AI. I figured Anthropic's FDE Residency would be a good way to teach her the basics. Would she fit?**

Probably not, going by the profile Anthropic describes. The Frontier Deployed Engineer (FDE) Residency, part of Claude Frontier Academy, is for hands-on software engineers who bring three things: strong fundamentals, a record of building with LLMs (large language models), and experience helping others adopt AI. It assumes that participants already have that background. Entry is by nomination only, and Anthropic says every Academy program has a high bar. Anthropic also says the Academy will grow to serve more roles over time.